In a customer support widget, a half-written reply sometimes stays on screen with a typing indicator forever after the customer interrupts the agent.

Claude Managed Agents (beta) previews text through `event_start` and `event_delta` events, and normally the buffered `agent.message` closes each preview. If a turn errors or is interrupted, that buffered event might never come. The `span.model_request_end` event still arrives, and it means no further deltas will follow. The widget should close every leftover preview at that point.

This Python SDK fragment assumes `previews` is a dictionary of in-progress snapshots keyed by event ID:

```python
for event in stream:
    match event.type:
        case "span.model_request_end":
            for event_id in previews:
                print(f"closing preview for {event_id}")
            previews.clear()
        case "session.status_idle":
            break
```

The two cases do different jobs. `span.model_request_end` cleans up after one model request, and `session.status_idle` ends the read loop on the session-level stream.